An unrecognized model ID, such as a routing alias whose `inferenceModels` entry doesn't set `behavesAs`, causes a Claude Desktop session on an LLM gateway to compact near 200K tokens. The session summarizes the conversation at that point even when the provider accepts more. If the model behind the ID accepts 1M-token requests, the administrator should declare the 1M context window for it.